`github.com/ledongthuc/pdf` is the Go library that Anthropic's legal summarization examples use to convert a PDF into text before Claude summarizes it. The other languages each have a counterpart. Rust uses `pdf-extract`, PHP uses `smalot/pdfparser`, Ruby uses `pdf-reader`, and Python uses `pypdf`. For TypeScript the library is `pdf-parse`, for C# it is `PdfPig`, and for Java it is `org.apache.pdfbox:pdfbox`.